Lena's first draft for organizing her company's AI users mirrors the org chart: fourteen boxes, including "North America," "EMEA," and one for each regional office. Each box mixes programmers with salespeople, whose usage looks nothing alike.

For consumption management in Claude Enterprise, groups work best when they follow job function and use case instead of hierarchy. "Engineering" and "Sales" are more useful than "North America" and "EMEA" because they map to distinct usage patterns. Functional groups also improve smart reports, which show what spend is producing: a report scoped to one team yields findings specific enough to act on.

Fourteen is also too many. More than 8–10 groups becomes hard to manage in Claude Enterprise. Lena should start with 4–6 functional groups and split one only if usage patterns within it clearly diverge.